**Staging on the Claude API, production on Claude Platform on AWS**

*We develop against the Claude API and deploy on Claude Platform on AWS. In staging I trace both message requests and agent sessions with OpenTelemetry. Is production going to cover fewer APIs?*

No, the two match. Claude Platform on AWS has the same OpenTelemetry coverage as the Claude API: Managed Agents and the Messages API both have the status "Available", and both cover all models. So the two kinds of work that you trace in staging, single requests and agent sessions, can be traced in production on whichever Claude model you run.

Check the exact product name in your deployment plan. Amazon Bedrock and Amazon Bedrock (bedrock-runtime) are separate AWS options, and they list OpenTelemetry for the Messages API only.